`ExternalKey` is the object that the Claude API returns from Get External Key (`GET /v1/organizations/external_keys/{external_key_id}`). It represents a CMEK external key config that belongs to the caller's organization. A successful request gives back one such object, the one whose ID was supplied in the path as `external_key_id`.